**`Stop` hook (Claude Agent SDK)**

`Stop` is the Claude Agent SDK hook event that fires when the agent finishes. A hook is a callback bound to one point in the agent loop, and it runs in your application process. The two common uses of `Stop` are validating the result that the agent produced and saving session state. The event is supported in both the Python SDK and the TypeScript SDK.